**Q: Naming rules for tools in a Claude connector directory submission?**

There are two, both from the directory checklist in the `build-mcp-app` skill of the `mcp-server-dev` plugin (anthropics/claude-plugins-official). A tool name must be at most 64 characters long, and it must be written in snake case or kebab case. Snake case joins words with underscores, as in `search_records`, and kebab case joins them with hyphens, as in `search-records`. A name such as `searchRecords` fits neither style. The checklist is the pre-flight list for submitting a remote MCP app to the directory, and it treats tool names as a hard review criterion like its other items.